**Q: How does the Zoom plugin's Raw Audio Capture example connect its `AudioCapture` class to the Zoom Video SDK on Windows?**

It uses a delegate class. In this example from Anthropic's knowledge-work-plugins repository, `AudioCapture.h` includes `zoom_video_sdk_delegate_interface.h` and uses the `USING_ZOOM_VIDEO_SDK_NAMESPACE` macro. `MyDelegate` derives from `IZoomVideoSDKDelegate`, the SDK's callback interface. It creates an `AudioCapture` in its constructor and deletes it in its destructor. The mixed audio callback (all participants) is forwarded to `OnMixedAudio`, and the one-way callback (a specific user) goes to `OnUserAudio`.

```cpp
class MyDelegate : public IZoomVideoSDKDelegate {
private:
    AudioCapture* m_audioCapture;
    
public:
    MyDelegate() {
        m_audioCapture = new AudioCapture("audio.pcm");
    }
    
    ~MyDelegate() {
        delete m_audioCapture;
    }
    
    void onMixedAudioRawDataReceived(AudioRawData* data) override {
        m_audioCapture->OnMixedAudio(data);
    }
    
    void onOneWayAudioRawDataReceived(AudioRawData* data,
                                       IZoomVideoSDKUser* user) override {
        m_audioCapture->OnUserAudio(data, user);
    }
    
    // ... other callbacks
};
```